A learner begins by planning ("Lay the groundwork"), moves on to supplying background ("Give AI the context and goals it needs") and then picks up working practices ("Build good habits for working with AI"). Delegation comes next ("Learn to work agentically"), followed by exploration ("Find the edge of Claude's evolving capabilities") and measurement ("Set benchmarks for the progress that matters to you"). Those six sections make up AI Fluency for Scientists, a beta Claude Academy course.